**Q: I've been reading through Anthropic's k12-teacher-skills repo. Am I right that the social studies teacher plan usually runs long because it repeats what's already on the worksheets?**

That matches what the `k12-lesson-differentiation` skill says. Its social studies reference names the most common overrun of the teacher plan's length budget (about 1,200 rendered words, or 3 pages) as a Worksheet tasks line that restates worksheet content instead of naming it. Worksheet tasks is a row in the plan's Tier Design table, limited to 40 words per cell. It is meant to name every printed task in order, as in the reference's example "Source A read (annotation guide), Sourcing organizer, Claim paragraph". The instruction for that row is "List items; don't restate their text."